Left at its default, the agent toolset in Claude Managed Agents (beta) executes every call with no approval step, since that default is `always_allow`. This suits the tools that only look at sandbox files: `read`, `glob` and `grep`. Tools that run commands or modify files, namely `bash`, `write` and `edit`, are better set to server evaluation with `auto`. Requiring approval through `always_ask` is advised for whichever of them has irreversible effects outside the sandbox, and for `bash` when your application passes along end-user text. Each choice goes in the tool's `permission_policy`.